**List Events (Managed Agents sessions, beta)**

List Events is a beta endpoint of the Claude API that returns the events recorded for one Managed Agents session. It is an HTTP GET request whose single path parameter is the `session_id` string:

```
GET /v1/sessions/{session_id}/events
```

The response carries a `data` array of `BetaManagedAgentsSessionEvent` objects. Those objects are ordered by their `processed_at` value, and each one has a `type` field, such as `user.message`, that identifies the kind of event.